Removing the first install early, during a certificate option change on an MCP tunnel in Claude Enterprise, has two parts in a fixed order. Start by removing any added hosts of the first install. After that, remove the first install itself, using its own name and directory. This early removal happens before the second install, the one with the new option, is set up, and only when its conditions are met.